A sales automation product sets up a place to hold credentials for each new customer, and a separate offboarding job retires it when the customer leaves. The developer wants each job limited to its own task.

On Claude Platform on AWS, credentials live in vaults, and vault operations map to distinct IAM actions with the `aws-external-anthropic` prefix:

| Action | Route |
| --- | --- |
| `CreateVault` | `POST /v1/vaults` |
| `ListVaults` | `GET /v1/vaults` |
| `UpdateVault` | `POST /v1/vaults/{id}` and the credential write routes |
| `ArchiveVault` | `POST /v1/vaults/{id}/archive` |
| `DeleteVault` | `DELETE /v1/vaults/{id}` |

Onboarding needs `CreateVault` for the vault and `UpdateVault` to add a credential through `POST /v1/vaults/{id}/credentials`. Offboarding needs `ListVaults` to find the vault, plus `ArchiveVault` or `DeleteVault` to retire it.